**Building an inventory of plugins**

Grace administers developer tools and keeps a spreadsheet of what each in-house Claude Code plugin contains, whether it looks ready to submit, and whether its README explains installation. She fills it in by hand.

The report from `claude plugin validate --json` has a top-level field for each column:

* `provides` lists the plugin's components by kind, or is `null` when the run can't list them. It requires Claude Code v2.1.326 or later.
* `directory` holds the results of the checks against Anthropic's directory, a subset of those run on a submitted plugin. It is `null` when there was no plugin to check and `--profile directory` wasn't passed. It requires v2.1.305 or later.
* `advice` has entries with `file` (the README), `message` (the advice), and `installLine` (the line to paste). It requires v2.1.295 or later.

```bash
claude plugin validate ./my-plugin --json
```